The `output-300k-2026-03-24` beta header turns on extended output, a beta feature of the Message Batches API. When it is sent, the cap on a batch request's `max_tokens` rises from 128,000 to 300,000, provided the model has a batches ceiling in the output limits table. The token limit parameter is named differently across SDKs: Java and PHP call it `maxTokens`, while C# and Go call it `MaxTokens`.